`max_tokens` is the only one of the three stops for Claude tasks that the Claude API enforces itself, and its reach is a single response. A stop is a limit applied from outside the model, which the model can't see. The remaining two stops, a cap on calls per task and a task timeout in seconds, are enforced by the application's own code.